**So with the Apollo plugin for Claude, I just type what I want in ordinary language?**

That's correct. The Apollo plugin for Claude Code and Cowork takes plain-language requests, and its marketplace listing gives one example for each of its 3 skills. For contact enrichment, the prompt is "Who is the CEO of Figma?" Prospecting from an ideal customer profile (ICP) is shown with "Find me 20 CFOs at Series B fintech companies in the US with over 200 employees." To load contacts into an outreach sequence, the example reads "Find and enroll decision-makers at my top 10 target accounts into my Q1 outbound sequence." Behind these requests, the skills chain multiple Apollo APIs together.